Friday afternoon at a cinema chain: a developer fixes the problem named in a failed plugin upload, sends it again, and is told about a different problem. She also worries that each attempt left a half-made plugin behind, and starts writing a cleanup job.

No cleanup is needed. When the Claude Enterprise Plugins API refuses an upload for breaking an upload requirement, it stores no plugin and no version. The response is normally a `400` with no `error_code`; its `message` explains what is wrong but might leave other problems unmentioned, which accounts for the second failure. Her pipeline should log the `message` on every attempt.

One case looks different: a request body above 200 MB returns `413` with the error type `request_too_large`. The server also makes checks beyond the documented rules, so a fully conforming upload can still be refused.